**Q: Can I count on Google's credentials to supply the project, and delete the project variables from our config altogether?**

Only for some credentials. On Claude Models on Google Cloud (Anthropic managed), the SDK clients (in beta) look at `ANTHROPIC_GOOGLE_CLOUD_PROJECT` first and `GOOGLE_CLOUD_PROJECT` second. With both unset, they use the project reported by Application Default Credentials, the mechanism through which the clients get their Google access token.

That last fallback works only when the credential type carries a project. A credential type that has none leaves the fallback with nothing to offer. To avoid depending on it, keep `ANTHROPIC_GOOGLE_CLOUD_PROJECT` set or pass the project to the constructor, for example as `project` in Python. A constructor value wins over the environment.